# FAQ: the message history of a multi-turn Claude agent with thinking

These answers cover agents on the Claude API that call tools with adaptive thinking (`thinking={"type": "adaptive", "display": "summarized"}`) and keep the conversation in one `messages` list. The examples come from Anthropic's inventory agent, a Python program that calls `claude-opus-5-6` and reads made-up shop records through a tool named `get_record`.

**The user has a second question. What has to be set up for it?**
Nothing new. Add the question as another user message at the end of the existing list and run the tool loop again. The thinking blocks from the first question are in that list already, because the loop stored every response whole.

**Does every turn have to fetch its data again?**
No. A tool result that sits in the history stays available in later turns. In the inventory agent's illustrative run, the first question leads `claude-opus-5-6` to fetch product MUG-7 and supplier SUP-2. When the user then asks about MUG-9, it fetches only MUG-9 and takes the supplier's 200-unit minimum order from the earlier result.

**May I rewrite or tidy older messages between turns?**
Leave them as they are and add new entries at the end. Preserved thinking ties each thinking block to the content that came before it, so the history should only grow.

**Is earlier thinking counted only once?**
It is counted in `output_tokens` when it is generated, as a share of that total and not as an addition to it. It then comes back as input on later requests. One run on Claude Opus 5.5 produced 595 output tokens in the first turn, 99 of them thinking, and 733 in the second, 148 of them thinking.